# How to Validate a Plugin Skill Before Finalizing It

Anthropic's plugin-dev toolkit for Claude Code includes a skill named skill-development, which supplies a checklist for authors to run before finalizing a plugin skill. A skill here means a directory holding a `SKILL.md` file and optional bundled resources. The checklist covers five areas: structure, description quality, content quality, progressive disclosure and testing. The steps below go through all five and give the full criteria for structure, progressive disclosure and testing.

1. **Inspect the structure.** Confirm that `SKILL.md` exists and opens with valid YAML frontmatter, and that the frontmatter carries both `name` and `description`. Check that a substantial Markdown body follows. Then look up every file that the skill refers to and confirm that it actually exists.
2. **Read the description.** Judge it against the description quality checks, which concern person, trigger phrases and concrete scenarios.
3. **Read the body.** Apply the content quality checks on writing form, length, examples and scripts.
4. **Check where each kind of material sits.** Progressive disclosure is the practice of layering content so that detail loads only as needed. Core concepts belong in `SKILL.md`, detailed docs in `references/`, working code in `examples/` and utilities in `scripts/`. `SKILL.md` must also reference these resources.
5. **Test the skill.** Four results are expected: the skill triggers on the user queries it was meant for, its content helps with the intended tasks, no information is duplicated across files, and references load when needed.

To run step 5, the skill suggests installing the plugin locally and asking questions that should trigger the skill:

```bash
cc --plugin-dir /path/to/plugin
```